An estimator using the claude-for-manufacturing plugin gets a bid or no-bid recommendation even when questions to the customer remain unanswered; the intake form contract does not hold it back. Instead, the form spells out how the answers could move it. For every open question it lists the affected line, or `all`, and the recommendation that line would take under each relevant answer, in `would_change_recommendation`. That list is mandatory for as long as a question is open, the condition signalled by `recommendation_provisional` being true.